**Which user was the agent acting for? Auditing in Claude Managed Agents**

To tell which end user an agent's actions were performed for, the audit trail needs a link to that person. Claude Managed Agents provides the link through the container that holds the user's credentials. The same mechanism spares you from operating a secret store yourself and from sending tokens along with each request. The container is the vault, registered once per user and referenced by ID on sessions.